409 Conflict from the Compliance API's Delete project endpoint, for a project in claude.ai's new projects experience, comes back when the project has a session that blocks the delete. Nothing is deleted in that case. The session of a thread connected to the project owner's computer is one example of a blocking session. This differs from a classic project, where a 409 comes from chats still attached. Only Claude Enterprise organizations can use the endpoint.